# Questions and answers: what only self-hosted Claude Managed Agents offers

A self-hosted Claude Managed Agents server uses the same routes, event stream, and error format as the hosted service. It also has four optional features that the hosted service lacks.

**Can model calls go somewhere other than the Claude API?**
Yes. With a choice of inference provider, your server can direct them to the Claude API, a cloud provider, or a model gateway of your own. Features such as web tools and fast mode depend on the provider that you pick.

**Can callers authenticate through our identity provider?**
Single sign-on does this. The server accepts tokens from your OpenID Connect identity provider and assigns roles by group.

**Does single sign-on disable the server API key?**
No, the server API key keeps working.

**Do vault secrets have to live in the server's database?**
They don't. The secret manager feature stores them in your own secret manager instead. It applies to the secrets of new vault credentials.

**How can an MCP server know which agent is calling it?**
Agent tokens answer that need. Each is a short-lived, signed token that accompanies an agent's MCP calls, and the receiver uses it to verify the calling agent.

**What separates single sign-on from agent tokens?**
The direction differs. Single sign-on concerns tokens that your server accepts from your identity provider, while agent tokens are sent out with MCP calls for another system to check.

**Is any of this required?**
All four features are optional.